**Q: How are findings ranked and reported in Claude Code Action's security review example?**

The example prompt for Security-Focused PR Reviews, in the Claude Code Action solutions guide, ends with two instructions:

```
Rate severity as: CRITICAL, HIGH, MEDIUM, LOW, or NONE.
Post detailed findings with recommendations.
```

That makes five severity levels. Three tools are allowed through the `claude_args` input:

```yaml
claude_args: |
  --allowedTools "mcp__github_inline_comment__create_inline_comment,Bash(gh pr comment:*),Bash(gh pr diff:*)"
```

`mcp__github_inline_comment__create_inline_comment` is for inline comments, `Bash(gh pr comment:*)` is for comments on the pull request, and `Bash(gh pr diff:*)` permits the `gh pr diff` command. The guide describes the expected output as a detailed security analysis with prioritized findings.